**Our router picks among Opus, Sonnet and Haiku per request. Which model IDs can go on an allowlist for unbuffered tool input?**

The Claude API feature you mean is fine-grained tool streaming, enabled by `eager_input_streaming: true` on a user-defined tool in a streamed request. Within those three families, thirteen models support it:

- **Opus:** claude-opus-5-6, claude-opus-5-5, claude-opus-5, claude-opus-4-8, claude-opus-4-7, claude-opus-4-6, claude-opus-4-5-20251101
- **Sonnet:** claude-sonnet-5-6, claude-sonnet-5-5, claude-sonnet-5, claude-sonnet-4-6
- **Haiku:** claude-haiku-5-5, claude-haiku-4-5-20251001

Two of the IDs carry a date suffix, claude-opus-4-5-20251101 and claude-haiku-4-5-20251001, so copy them exactly. Several Fable and Mythos models support the feature too, should your router expand to those families.